Picture a research company whose app summarizes uploaded reports and sends a report to the Claude API only if it is under 200,000 tokens. The company switches its requests to a newer model. Updating the sending call alone is not enough, since a report that fit under 200,000 tokens before may now come to more. Token counts are specific to a model, so the app must also name the newer model in its `client.messages.count_tokens()` calls and count every request with it.